Zoom Rivet SDK, as the `rivet-sdk` skill in the partner-built Zoom plugin for Claude describes it, is a Node.js framework for the server side of Zoom integrations, used from JavaScript or TypeScript. The skill names four areas that it covers: OAuth and token handling, webhook event consumption, typed REST API endpoint wrappers, and multi-module server composition. The plugin is published in the anthropics/knowledge-work-plugins repository on GitHub.